A user types "My name is Alice." and, one turn later, "What's my name?" The second request to `claude-opus-5-6` can be answered because it includes the first exchange. In Python code using the Anthropic SDK, that comes from two appends on every turn: a `user` entry ahead of the call to the Claude API and an `assistant` entry once it returns.

```python
messages = []

def send(user_message):
    messages.append({"role": "user", "content": user_message})
    response = client.messages.create(
        model="claude-opus-5-6", max_tokens=16000, messages=messages
    )
    assistant_message = next(
        (b.text for b in response.content if b.type == "text"), ""
    )
    messages.append({"role": "assistant", "content": assistant_message})
    return assistant_message

send("My name is Alice.")
send("What's my name?")
```